An application built on `claude-haiku-5-5` can resume a paused turn, and that is the only Haiku model on the supported list. Sonnet users have three choices, namely `claude-sonnet-5`, `claude-sonnet-5-5` and `claude-sonnet-5-6`. Opus users have four: `claude-opus-4-8`, `claude-opus-5`, `claude-opus-5-5` and `claude-opus-5-6`. These eight are the Opus, Sonnet and Haiku models supported by the beta Resumable Messages feature.